**Balancing cost and quality from C#: which effort levels exist?**

*Hi all, I'm fairly new to the Claude API and I'm building a .NET service. I'd like a knob for trading spend against answer quality. I've heard there's an "effort" setting, but I don't know what values it takes or whether it should be paired with something else.*

The Anthropic C# SDK offers `Effort.Low`, `Effort.Medium`, `Effort.High` and `Effort.Max`. You pick one inside `OutputConfig` on the request. For control over cost versus quality, pair it with adaptive thinking, which is the `ThinkingConfigAdaptive` type assigned to `Thinking`. These two lines go in your `MessageCreateParams` initializer:

```csharp
Thinking = new ThinkingConfigAdaptive(),
OutputConfig = new OutputConfig { Effort = Effort.Medium },
```

Swap `Effort.Medium` for any of the other three values to move the knob.